A finance director reviewing a proposal asks a fair question: if each executive can already get an AI assistant to write a summary, why build one common report for all of them?

Asana's Chief Product Officer, Arnab Bose, addressed this in Anthropic's September 29, 2026 article on Asana. He was discussing At-Risk Renewal, an Asana agent that sends leaders a daily digest on renewals in danger. "They could probably have Claude generate a report for themselves," he said. "But how do we get to the place where there's standardization of the report, there's a shared workspace, and it keeps getting better with every single run?"

His three goals match how the digest works. It always uses the same three buckets (positive momentum, negative momentum, recommended follow-ups), it lands in a shared space, and leaders coach the agent to remember things for the next run.